**A parser that expects a bare array of tunnels**

Marta, a junior developer at a travel startup, is fixing a script that crashes when it loops over her organization's MCP tunnels. The code treats the whole response body as a list.

The body is an object. The List Tunnels endpoint of the Anthropic Admin API, `GET /v1/organizations/tunnels`, returns two top-level fields:

- `data`, an array of `BetaOrganizationTunnel` objects
- `next_page`, either a string or `null`

Marta's loop should iterate over `data`. Her type definition should also allow `next_page` to be `null`: a string is the opaque cursor for the next page, and `null` means that no more results exist.

Since the endpoint is deprecated and will be removed after a migration window, the repair holds only for that period. New integrations should call `/v1/tunnels` on the Claude API, which supersedes it.